Pasted findings, uploaded drawings and file exports are enough to run the supplier escape chain in Anthropic's Claude for Manufacturing plugin, so a plant with nothing connected can still use it. Inspector notes, an inspection export or a customer complaint supply the nonconformance, and the drawing and specification arrive as PDF. If Microsoft 365 or an ERP (Oracle NetSuite or Infor M3) happens to be connected, those systems are read as well. The skill with these terms is `supplier-escape-to-alternate-source`.